Anthropic's retirement emails go to customers with active deployments of the affected Claude model on the Claude API. Customers who reach Claude through a cloud platform should not depend on such an email, and this holds even for a platform that Anthropic operates, such as Claude Platform on AWS or Microsoft Foundry. They should instead check which retirement dates apply to the platform they use.